The state of the parent chat decides what to do with a generated file or artifact that returns 404 from Anthropic's Compliance API. A deleted chat, shown by a `claude_chat_deleted` activity or a populated `deleted_at`, means lost content and an ID to take out of the queue. A chat that itself returns 404 falls under the chat-not-found error. An undeleted chat lets you compare the ID with the `artifacts` and `generated_files` arrays on its messages, where an unlisted file might have been deleted separately. The call for this lookup is Get chat messages.